**Worked example: an admin leaves the Development Partner Program**

Priya is a Claude Console admin at a software company on prepaid billing, and she is authorized to enter into agreements for it. Some months ago she enrolled the company in Anthropic's Development Partner Program, under which an organization voluntarily shares its Claude Code sessions with Anthropic. When she clicked "Join," she was asked to agree to Anthropic's Service Specific Terms for the Development Partner Program, and she accepted them.

The company has now decided to stop participating. An organization may leave the program at any time, so Priya can act today.

1. She opens her Claude Console account and navigates to Settings > Privacy controls.
2. She locates the Development Partner Program section.
3. She clicks "Leave."

Her engineering lead asks whether this erases the sessions that the company has already shared. Priya explains that it does not. Opting out ends participation, but data provided before that point is still retained for up to two years.

The lead then asks how the retained data is handled. Priya gives two facts from the program's terms of operation. Data shared through the program is stored securely, and two years is the upper limit on how long it is kept. Whatever is used for model training is not associated with other customer information.

In her note to the team she writes: "We have left the Development Partner Program through Claude Console. Claude Code data we shared earlier may remain stored by Anthropic for up to two years."